**Can one customer organization link to several of my user profiles?**

*In Claude Platform OAuth linked billing, I planned to create three user profiles for one customer's teams and link all of them to that customer's Claude organization. Will that work?*

No. In the linked billing beta, the link is stored as a connection: the record that ties a customer's Claude organization to one of your app's user profiles. An organization can hold just one connection to your app at a time, so only one of those three profiles can be linked to it.

The limit applies from the other direction too. Each of your profiles can have a single connection at a time, so one profile can't be tied to two organizations at once. An attempt that conflicts with either limit can return `user_profile_already_linked`.